When a request to archive an MCP tunnel through the Claude Admin API fails with HTTP 403, inspect `error.details.error_code` in the response body. The deprecated beta Archive Tunnel endpoint can return the general HTTP errors like any other method, and it also lists one specific code that is paired with status 403. The value found at `error.details.error_code` in that case is `sandbox_egress_restricted`.